# Memo to a new teammate: extending Claude beyond plain messages

You asked which extensions to the Claude Messages API stay inside zero data retention (ZDR, covering Legacy ZDR and the beta EFS ZDR) or HIPAA readiness. The four you named fall into three groups.

**Operating a screen or browser.** Computer use (`computer` toolset or tool) and browser use (`browser` toolset) are client-side tools, and both are ZDR eligible. With computer use, screenshots and files are captured and stored in your environment, not by Anthropic, and the tool is HIPAA eligible. Browser use is not covered under HIPAA readiness, even though Anthropic does not run the browser actions. Requests that include it are not blocked, so a successful call tells you nothing about coverage.

**Finding a tool among those in the request.** The tool search tool (`tool_search`) runs on Anthropic's side. On every call it searches the request's tool definitions in memory, and nothing is stored once the response is returned. Its rating matches browser use: eligible for ZDR, ineligible for HIPAA readiness.

**Skills and MCP.** Agent Skills qualify for neither arrangement, through `/v1/skills` or through `/v1/messages` with `skills`, and skill data is retained according to standard policy. The MCP connector (`mcp_servers` in `/v1/messages`) has the same rating and also follows standard policy. MCP tunnels (`/v1/tunnels`), a research preview, is ineligible for both as well. For its data-flow boundary and subprocessor details, read the Security model section of the MCP tunnels on Claude Platform page.

One caution on scope: these are Messages API ratings. In Claude Managed Agents, no feature is eligible for Legacy ZDR or HIPAA readiness, apart from self-hosted Managed Agents under Legacy ZDR.